Kwame, a support engineer, hears from a colleague that Claude Code still seems to be the old version even though an update was attempted. He asks for the exact on-screen text, because two different messages cover this.

When a Claude Code update fails release verification, the update is not installed and the message reads:

```
Release verification failed for Claude Code <version> (<reason>). The update was not installed.
```

The version and the reason in parentheses are the details Kwame should collect. When an auto-update fails, Claude Code instead shows `Auto-update failed · Run claude doctor`, which points to a command his colleague can run in the terminal:

```
claude doctor
```

Both messages are installation problems, so Kwame treats them as installation troubleshooting and does not assume the new version is in place.